Each added host in a Docker Compose install of a Claude Enterprise MCP tunnel needs its own copy of the new certificate during a switch to a certificate authority (CA) that setup added. The switch happens on the first host, and once that host serves the new certificate, you copy it to every added host. An install that has only its first host has nothing to copy. Running setup on an added host is not the method: it can add a second CA to the tunnel and replace that host's certificate.